Fetching a ticket's session join token by Event ID and Session ID is one of seven read operations on Zoom Events sessions that share a classic OAuth scope. The other six list sessions, get one session's information, list its reservations, interpreters and polls, and get its livestream configuration. The Zoom plugin in anthropics/knowledge-work-plugins files all seven, in `classic-scopes.md`, under both `zoom_events_sessions:read` and `zoom_events_sessions:read:admin`.